**Why a search-and-replace should skip two models**

Rewriting every thinking request in a codebase to `"adaptive"` goes too far when some calls target Claude Opus 4.5 or Claude Haiku 4.5. Neither model has adaptive thinking on the Claude API, so there is nothing to convert those calls to while the model stays the same. They continue with extended thinking, meaning `thinking.type` of `"enabled"` together with `budget_tokens`. Calls to Claude Opus 4.5 use a deprecated model, and their budget goes away once they move to a model with adaptive thinking.